**Is setting `SSL_CERT_FILE` all it takes for a Docker Compose install of self-hosted Claude Managed Agents to trust our own CA for an MCP host? We've never set it before.**

No, the authority's certificate also has to be mounted into the container:

1. Place `ca.pem` next to `docker-compose.yml` and run `chmod go+r ca.pem`.
2. Uncomment the mount to `/etc/cma-server/ca.pem` in `docker-compose.yml`. If the `cma-server` service has a `volumes:` list of its own, add the mount to it as well.
3. Set `SSL_CERT_FILE=/etc/cma-server/ca.pem` in `.env`.
4. Recreate the service:

```bash
docker compose up -d --force-recreate cma-server
```

Run that from a terminal with no `ANTHROPIC_`, `CMA_`, `SSL_CERT_`, or proxy variables set, reusing the `COMPOSE_FILE` value or `-f` options that started the stack. Allow the MCP host afterward.